Harness / infra is the root-cause bucket, used when hill-climbing a Claude-powered app against a fixed eval, for a case that errored before the model produced a scorable output. Typical causes are an auth failure, a timeout, a rate limit, or an environment setup problem. The harness is the code that runs the eval cases. The fix is to repair it, and until then errored cases are excluded from the score's denominator.